**Our backend posts to the Claude Messages API over plain HTTP, with no SDK. Is incremental output a separate endpoint, or a setting on the normal call?**

It's a setting on the normal call. Put `"stream": true` in the body of the request that creates the Message, and the response comes back incrementally as server-sent events (SSE) rather than as one finished JSON object:

```json
{
  "model": "claude-opus-5-6",
  "max_tokens": 1024,
  "stream": true,
  "messages": [{"role": "user", "content": "Hello"}]
}
```

Your backend then reads a sequence of events, each with a named type and JSON data, from `message_start` through to `message_stop`. Text shows up in pieces inside `content_block_delta` events along the way.